Learning which feature trial users missed, or where user segments differ about onboarding, calls for asking many digital twins rather than one. The prompts "Survey trial users on the one feature they went looking for and could not find" and "Run a focus group on our new onboarding flow and show me where the segments disagree" do this in Claude. Both are suggested in the marketplace listing for the august connector.